**Handoff memo: how our support bot deals with declined Claude API requests**

You're inheriting the refusal path, so here is what it does and where its rules come from. A refusal is the response we get when a Claude model declines a request.

The recovery logic lives in our own application. Our code notices that a request was refused and then submits that same request to a second model. Anthropic publishes this approach as an example, under the title "Retrying a refused request on another model". The other routes on Claude Platform are server-side fallback and client-side fallback through SDK middleware, such as `BetaRefusalFallbackMiddleware` in the Anthropic Python SDK. We use neither at present.

Once a retry has happened, the rest of that conversation continues on the second model. This is part of the pattern, so please don't "fix" it by routing the next message back to the model that refused.

Refusals are sorted by a refusal category. When you meet a value you don't recognize, look it up in Anthropic's refusal categories reference, which explains what each value covers and how to handle it. Don't infer the meaning from the name.

Two roadmap items touch this code: moving overnight ticket summaries to batches, and trying Managed Agents for escalations. A refusal can appear in both, and in threads and compaction too. Before either project starts, read Anthropic's refusal responses reference, which describes how a refusal shows in each of those four settings, what fields it has and when it arrives. Test our detection step against that description for each setting we adopt.

Last, if someone turns on fast mode with `speed: "fast"`, our retry must delete `speed` to run at standard speed, and may keep it only where we have fast mode on the second model, with any beta that it needs.